"AI Fluency for educators" on Claude Academy teaches participants to use the 4Ds of the AI Fluency Framework (Delegation, Description, Discernment, and Diligence) when designing a course. Three design tasks are covered: identifying the essential course content, mapping the learning journey, and articulating learning objectives that are measurable.